# Reference: the `ant` CLI command groups for memory stores

A memory store in Claude Managed Agents is a persistent filesystem-like store that an agent can read from and write to across sessions. The preview `ant` CLI, as used in the "Agents that remember" workshop of Code with Claude 2026, divides its memory store commands into three groups. Running a group with `--help` explains it.

- `beta:memory-stores` handles the stores themselves: create, retrieve, update, list, delete and archive.
- `beta:memory-stores:memories` handles individual memory entries.
- `beta:memory-stores:memory-versions` handles edit history.

## Listing

The second and third groups each offer `list`. With a store ID in `$MEM`, these commands show the files or entries that an agent wrote along with their full edit history:

```bash
ant beta:memory-stores:memories list --memory-store-id "$MEM"
ant beta:memory-stores:memory-versions list --memory-store-id "$MEM"
```

The workshop uses this output for debugging, because it makes visible what the agent decided to remember and the organization it gave those memories.

## Retrieving

The list output supplies a `memory_id` or a `memory_version_id`. Either one can then be used, together with the store ID, to fetch a single item:

```bash
ant beta:memory-stores:memories retrieve \
  --memory-store-id "$MEM" --memory-id <mem_...>

ant beta:memory-stores:memory-versions retrieve \
  --memory-store-id "$MEM" --memory-version-id <memver_...>
```

The first command returns one memory entry and the second returns one version from the history. No view flag is needed to read the text, since retrieve defaults to `--view full` and therefore populates `content`.